The tool runner in the Claude SDKs (beta) executes tools that Claude calls, and it expects structured data, such as a JSON object or a number, to be encoded as a string before a tool returns it. In Python, each of these lines serves as the return statement of a tool function:

```python
return json.dumps({"temperature": "20°C", "condition": "Sunny"})
```

```python
return str(a + b)
```

TypeScript tools do the same with `JSON.stringify({...})` for objects and `String(input.a + input.b)` for a numeric sum.